When a chat window renders nothing but text blocks, an agent on `claude-sonnet-5-6` can seem mute while it works through its tools. The commentary has somewhere else to live: each between-call note comes back as a separate thinking block, and the default leaves that block without text. These notes are called progress updates. To fill them in on the Claude Messages API, include the beta `thinking-display-updates-2026-08-18` and give `thinking.display` the value `"updates"`, then render the thinking blocks that contain text.